A research team holding archival tissue may want spatial proteomics without staining it further or using up samples. According to Strand AI's Claude marketplace listing, teams can get this by predicting protein-marker channels from routine H&E histology slides. The tool the listing credits is Lattice, available through the Strand AI connector for Claude.